The team behind a board-game rulebook editor gave its lead agent two helpers and a one-line prompt, "You edit rulebooks." Nothing tells the lead which chapter goes to whom or which decisions are its own.

For a multiagent session in Claude Managed Agents (beta), the coordinator receives delegation tools automatically and decides when to use them, so guidance on delegating belongs in its `system` prompt. That prompt should cover four points: what to hand off and to whom, how many subagents to run at once, what the coordinator keeps, and what is too small to delegate. A Python example of the argument:

```python
system=(
    "Send each chapter path to an Example writer, three at a time. "
    "Send the glossary path to Terminology editor. "
    "Keep rule decisions and the final summary for yourself. "
    "Fix single sentences yourself instead of delegating."
)
```

Subagents see none of the coordinator's conversation, so each task must include paths, constraints and report format.